Caylent Accelerate, the Claude-based agentic delivery system from the AWS consultancy Caylent, is also used before a contract is signed. At that pre-sales stage it analyzes a prospective customer's environment and produces a complexity breakdown, a time estimate and projected savings. The analysis takes hours rather than weeks, so the first sales conversation starts from evidence.